Measurable improvements to a software factory, achieved without building the orchestration in-house, were reported from early testing of Claude Managed Agents for Amazon Bedrock. The claim comes from KnowBe4, which said that security is what it sells, so its agents have to meet the same bar. In its description, the agent loop is operated by Amazon Bedrock, the agents' tools remain in KnowBe4's own AWS account, and its existing IAM, VPC and audit controls apply.